**We have people joining and leaving all the time, plus a waitlist to sort through. Which tools does the DataCamp plugin give Claude for teams and membership?**

The DataCamp plugin's page in the Claude marketplace lists several. For teams, there are `create_team`, `delete_team` and `add_team_member`. A group can be retrieved with `get_group`, and `create_invite_link` makes an invite link. Waitlist decisions have a tool for each outcome: `approve_waitlist_entry` and `deny_waitlist_entry`. The listing states that team admin, meaning the management of groups, members and assignments, is unlocked by authenticating, whereas catalog search and lookup need no sign-in.